The mobile team's API changed last sprint, and a junior engineer has been told to bring the saved calls in Postman up to date, along with the responses stored there. She would like to hand part of that to Claude and needs to know whether both halves are covered.

Both are covered by the Postman connector for Claude, which has a matching set of four tools for each. For Postman requests, the tools are createRequest, updateRequest, deleteRequest and getRequest. For Postman responses, they are createResponse, updateResponse, deleteResponse and getResponse. The same four verbs, create, update, delete and get, apply on each side. Her job of revising existing items points to updateRequest and updateResponse, while anything new in the API points to createRequest and createResponse. The connector is added from its Claude marketplace listing.